**Which Console toggles come first when upgrading a legacy-scope customer? Just `billing:attribution`?**

Two settings, not one. For Linked billing (beta, part of Claude Platform OAuth), open your OAuth app in the Claude Console and go to the **Permissions** tab. Turn on `billing:attribution` under **Billing**, and also turn on **Offline access**. Both are needed before a customer on the deprecated `org:billing_attribution` scope can be given their own tokens, because the new approval asks for `billing:attribution offline_access`.

`auth.claude.com` refuses a pushed authorization request with `invalid_scope` when it asks for a scope that the app doesn't have. It also refuses one sent in the few minutes after a scope change, so wait and send it again. Confirm that the app has a default workspace before the customer approves again.